`formatValue(value, format)` is the number-formatting helper in the build-dashboard skill, which belongs to the data plugin in Anthropic's knowledge-work-plugins GitHub repository. Its `switch` statement recognizes three formats: `'currency'`, `'percent'` and `'number'`. With `'percent'`, the value is printed with one decimal and a `%` sign. Any other format string reaches the default branch, which returns `value.toString()`.

```javascript
case 'percent':
    return `${value.toFixed(1)}%`;
```

```javascript
default:
    return value.toString();
```